**Q: I spent a while marking each organization's use in the Verification Portal. If I decline the EFS terms now, do I lose those answers?**

They're kept. On Claude Platform, you decline the Enterprise Frontier Safeguards (EFS, in beta) terms by clicking **Finish without terms**, or **Cancel** when that button isn't shown, and both preserve the use that you marked for each organization. The eligible ones marked **Internal use** get the data retention exemption, which allows supported Covered Models (models that require data retention) under existing Legacy zero data retention. One thing doesn't happen on this route: neither button creates a new organization. The terms stay available if your company decides to accept them later.